**Finished sessions are safe when I switch self-hosted Claude Managed Agents to the egress gateway on Kubernetes, right? Only running ones get disrupted?**

No. Sandboxes created before the switch can't start their workers afterward, so you delete all of them. That permanently removes the `/workspace` files of every session in the environment, finished ones included. Copy the files you need first, then run:

```bash
kubectl -n cma scale deployment cma-dispatcher --replicas=0
kubectl -n cma delete sandboxwarmpools --all
kubectl -n cma delete sandboxclaims --all
```

On Google Kubernetes Engine (GKE), also run `kubectl -n cma delete sandboxes --all`. Repeat `kubectl -n cma get sandboxes,pods,pvc` until it finds nothing. An environment that has never run a session can skip this step.